**Q: My bank in Claude's Personal Finance says "Sign-in expired." Did I lose my budgets?**

No. Banks sometimes end Claude's access, and the bank then shows "Sign-in expired" or "Claude's access to this bank has ended." To fix it, go to Personal Finance (in beta on Pro, Max, and Ultra plans in the US only) and open your linked accounts. On the web and Claude Desktop, click the three-dot menu ("...") and then "Manage linked accounts"; on iOS and Android, tap the gear icon. Select "Sign in again" on that bank and use the same bank login you originally linked it with. Success looks like "Claude can read [bank] again," and your dashboard stays as it was.